# Troubleshooting a session in progress in Claude Code Desktop

These entries cover situations that come up while Claude is working in the **Code** tab of the Claude desktop app. A session is a conversation with Claude about your code.

**Claude is going the wrong way.**
You can redirect it at any point. To halt it right now, click the stop button. To adjust course while the current action keeps running, type your correction and press **Enter**.

**I have a question, but asking it would pull the session off track.**
Open a side chat. It lets you ask the question without derailing the main thread.

**I can't tell what the session is running.**
Open the tasks pane, where you can watch the subagents and background commands that the session has going.

**I need to run a command myself while Claude works.**
Press ``Ctrl+` `` to open the terminal and run commands alongside the session. To look at a file, click its path and it opens.

**The panes are in an awkward arrangement.**
Drag them. The chat, diff, terminal, file, and browser panes can go into whatever layout you want.

**The task is taking longer than I expected, and I need to close the app.**
Move the session you already started to the cloud. Work in the cloud continues even when the app is closed. If you know ahead of time that a job will be long, send it to the cloud from the start.